**How to onboard a firm to Claude Cowork in the order Airtree used**

The venture capital firm Airtree brought its teams onto Claude Cowork with a one-hour course that its Data Lead built. Partner Jackie Vullinghs described the course and its results to Anthropic, noting that each step compounded. The sequence below follows Airtree's example.

1. **Tailor the training to each function.** Airtree's course was fitted to the firm's different functions.
2. **Begin with the basics.** The course started there.
3. **Connect the tools people already use.** This came second in the course. Vullinghs said Cowork's value scales with the number of systems connected to it, and has linked Cowork to a personal CRM built with Claude Code.
4. **Build up to creating Skills.** Airtree staff create Skills to automate routine tasks, and the course led up to making them.
5. **Share Skills across teams.** At Airtree, a Skill built by one person could be used by everyone. Vullinghs said that use across teams multiplied Cowork's value and turned it from an individual productivity tool into shared firm infrastructure.

By the end of the course, according to Vullinghs, the team was enthusiastic in a way unlike typical tool rollouts. The response was not "this seems useful" but "this is going to change how I work."